**A clarifying question or a plausible guess**

"What's the weather?" gives a `get_weather` tool nothing for its required `location`. One possible Claude API response asks the user where. Another fills in `"location": "New York, NY"`. Inferring a value is particularly associated with the Claude Sonnet family (Claude Sonnet 5.6, for example), which might also ask, especially if prompted to think before outputting a tool request. Noticing the gap and asking is much more likely with the Claude Opus family (Claude Opus 5.6, for example). More ambiguous prompts and less capable models make the behavior especially uncertain, and it carries no guarantee.